The matcher `^mcp__.*__release$` in a Claude Code `PreToolUse` hook catches the `release` tool on every MCP server. This entry in the project's `.claude/settings.json` uses it to run a release-gate script before any release call:

```json
{
  "hooks": {
    "PreToolUse": [
      {
        "matcher": "^mcp__.*__release$",
        "hooks": [
          { "type": "command",
            "command": "${CLAUDE_PROJECT_DIR}/.claude/hooks/release-gate.sh",
            "args": [],
            "onFailure": "block" }
        ]
      }
    ]
  }
}
```

The script is saved as `.claude/hooks/release-gate.sh` and must be made executable with `chmod +x`. The `onFailure` key needs Claude Code 2.1.295 or later. On Windows outside WSL the bash script can't start, so every release is blocked.